**Streaming requirement in the Anthropic Python SDK for large `max_tokens`**

The Anthropic Python SDK requires streaming once a Claude Messages API request sets `max_tokens`, the limit on response length, above about 21k. A plain non-streaming call therefore stays below that mark even when a very long output is wanted. The value 20000 is one such choice:

```python
response = client.beta.messages.create(
    model="claude-opus-5-6",
    messages=[{"role": "user", "content": prompt}],
    max_tokens=20000,  # Python SDK requires streaming for max_tokens above ~21k
)
```